# Troubleshooting: /ship is disabled, and who can turn it back on

**Symptom:** You type `/ship` or `/steward` in Claude Code, and a message says that a skill, a plugin, or a policy is in the way. (`/ship` opens a pull request and has Claude keep working on it, and `/steward` starts that follow-up on an open pull request.) The wording tells you whether you, an administrator, or an Owner has to act.

### `Skill "ship-local" is disabled via skillOverrides`

The message also appears for `steward`. Take the command's entry out of `skillOverrides` in your settings. If the entry is in managed settings, ask your administrator to change it.

### `/ship comes from the built-in plugin Ship`

A variant reads `Nothing started. Claude Code's built-in /ship comes from the Ship plugin`, and both have `/steward` versions. Work in this order:

1. If the message names a setting such as `disableBundledSkills`, remove that setting.
2. In a terminal session running Claude Code v2.1.359 or later, enter `/plugin` at the prompt, open the **Built-in** tab, and turn on **Ship**.
3. If it was your organization that turned the plugin off, go to your administrator.

### `Bundled skills are disabled by your organization's policy`

This one needs an Owner. Ask one to turn on **Plugins and skills** in the admin settings at https://claude.ai/admin-settings/skills?tab=policy.